**Who answers a paused tool call in Claude Managed Agents? Is there a built-in approver I can switch on from Rust?**

You answer it, through a function that you write. Under the `auto` permission policy a tool call can pause for approval, and the Rust event loop passes the tool's name and input to your `approve` function. Managed Agents is a beta feature, reached through `client.beta()` in the Anthropic Rust SDK.

`approve` has two legitimate designs: it can put the question to a person, or it can apply a rule of your own. If no one is watching the run, the function should deny the call. Never write it so that every paused call is allowed.